A mobile developer's formatter plugin lives in `tools/formatter` inside the company monorepo, while the team's Claude Code marketplace is a separate repository. He has been considering splitting the plugin out into a repository of its own just to list it.

The split is unnecessary. A `git-subdir` plugin source points at one subdirectory of some other git repository, and Claude Code installs only that subdirectory:

```json
{
  "name": "formatter",
  "source": {
    "source": "git-subdir",
    "url": "https://github.com/your-org/monorepo.git",
    "path": "tools/formatter"
  }
}
```

The `url` field accepts either a full git URL or GitHub `owner/repo` shorthand, so `your-org/monorepo` would also work. The `path` field names the subdirectory that contains the plugin. For a plugin inside the marketplace repository itself, a relative path is the right source instead.